**Q: With thinking switched off, is `block_binding` just ignored? Or maybe on some Claude models at least?**

It is not ignored on any of them. Sending `block_binding` with thinking type `"disabled"` returns a 400 on every Claude model, so this configuration always fails:

```json
"thinking": {"type": "disabled", "block_binding": {"prefix_mismatch_behavior": "drop_block"}}
```

The object belongs to the `thinking-binding-controls-2026-08-01` beta and sets how the Claude API treats replayed thinking blocks whose earlier conversation was edited. It is accepted only where the request's thinking type allows it. Leave it out of any request that disables thinking. If you are replaying such a request to measure preserved-thinking drops, change the type to `adaptive`, which does not alter the verdict.